**Delegated access to smart reports**

Delegated access lets specific team leads or department heads run smart reports without being made admins. Smart reports are Claude Enterprise analyses of how a team uses Claude. The roles that can delegate this access are Primary Owner, Owner, or a custom role holding both Analytics and Identity & Access permissions. A delegate's reports are limited to the groups, departments, or cost centers assigned to that person.